**What do the two `allowed_callers` values mean on web search?**

*Saw `["direct"]` in one Claude config and `["code_execution_20260120"]` in another. Lost.*

The field decides how Claude invokes the search, and every web search tool version accepts it.

- `["direct"]`: Claude calls web search itself.
- `["code_execution_20260120"]`: Claude calls it from code execution. This is dynamic filtering, where code trims the results before they reach the context window.

From `web_search_20260209` onward, the code execution value is the default, so omitting the field there means dynamic filtering. That feature is available with Claude 4.6 and later models and Claude Mythos Preview. Models that don't support programmatic tool calling require `["direct"]` on these versions; without it, the API returns a 400 error telling you to set it.